**When Claude Code spell checking underlines a word**

Spell checking in Claude Code, once turned on with the `spellcheck` setting, acts when you pause typing in the prompt input: it underlines the words that your checker's dictionary (aspell, hunspell, or ispell) doesn't know. The word you're in the middle of typing is left alone until you move past it. To confirm the feature is active, type a misspelled word, add a space, and look for the underline.